**Q: What did DXC see in its testing that made Claude stand out from other models?**

DXC Technology reported four findings from its own model testing in Anthropic's case study. Commercial claims files can run hundreds of pages, and Claude held context on them where other models, in the words of DXC executive Bill Pieroni, "just lost the thread." First-pass correctness on complex logic was "far better from the onset," without the retry loops other models needed. Instruction adherence held on DXC's ten-case demo. Finally, Claude's explanations came out ready for a compliance officer to sign off on without a translator, which Pieroni said the team found "truly differentiating and a unique moat." These are DXC's results from its own evaluation.